**Q: I'm writing a helper for anthropic-sdk-typescript that feeds part of an API response into the next request. Any traps?**

The repository's CLAUDE.md names several for helpers, its term for hand-written public code built on the generated client. Carry the raw data across, because rebuilding it from typed properties drops whatever this version doesn't model. When you mean to omit a value, leave the key out instead of sending `null`, since the API can treat the two differently. Treat an empty list as a real value, not as absent. And never change a list or map that the caller passed; copy it first and work on the copy.